**Q:** I'm making my first contribution to anthropics/anthropic-sdk-rust and spotted a sentence in CLAUDE.md that I'd like to reword. It's just a Markdown file, so I can edit any part of it in my pull request, can't I?

**A:** Not any part. The repository holds Anthropic's Rust client library for the Claude API, which programs import as `anthropic`, and a generator writes most of its CLAUDE.md. The exception is the part headed "This repository's own rules", which holds the rules about the repository's hand-written code. If your sentence sits under that heading, edit it there. A change anywhere else in the file belongs in the generator.